Refusing a tool call is sometimes not enough, because the agent also needs to hear what was wrong with it. In a terminal attached to a Claude Managed Agents session with `ant beta:sessions connect`, the "Allow tool call?" prompt has an option for this: "No, and tell the agent why". Anthropic's `ant` CLI turns the answer into a `user.tool_confirmation` event and puts the text that was typed into `deny_message`.